Am I right that the Code with Claude session "Building with Claude on Google Cloud" was just Claude plus Google Cloud, with no agent tooling on top?

No, the session's description named more than those two. It said the live build would use "Claude and Google Cloud alongside subagents, MCP servers, and custom skills." Those three tools were listed as part of how the feedback app would be built during the thirty-minute run from zero to deployed. The app was described as spanning five roles and the full software lifecycle, and subagents, MCP servers and custom skills appeared in the listing right next to Claude and Google Cloud as what the build would draw on.